**Running slow MCP operations without blocking**

A tool call that starts a CI pipeline or waits for a person's approval cannot answer instantly. One way for a Model Context Protocol (MCP) server to deal with this is to hand the client a durable handle in place of the final answer and let the work continue asynchronously. Holding that handle, the client checks progress by polling, answers questions that come up midway, and collects the outcome later, including after a reconnect. The MCP extension that defines this pattern is called MCP Tasks.